**What are the overall steps for setting up Enterprise Frontier Safeguards on Google Cloud?**

*New to this. Before I start clicking around, what does setup look like from start to finish on Claude Models on Google Cloud (Anthropic managed)?*

Setup of Enterprise Frontier Safeguards (EFS, in beta) on that platform comes in three parts:

1. Add your cloud resources, meaning the storage bucket and the encryption key.
2. Enable EFS on a workspace.
3. Check that the setup is right.

Do your planning ahead of part one, since certain choices along the way are permanent. Settle which workspaces will use EFS, which cloud account and region will hold the bucket, and who on your team has to take part. You reach the Claude Console for this work by opening it from the Google Cloud console.